JSON waypoints are one of two waypoint file formats in the clinical-trial-protocol-skill, found in the anthropics/life-sciences repository. A waypoint is a file in the `waypoints/` directory where the skill stores analysis data. Steps 0 and 1 write theirs as JSON: structured data meant for programmatic access, small in size at 1-15KB, and easy to parse and reference.